**Q: We're replacing our hand-written HTTP layer with a Claude SDK. The old code has a map from endpoint to beta header for agents, tunnels and memory stores. Keep it or delete it?**

For calls made through the SDK's beta namespace, you can delete it. That namespace is `client.beta`, spelled `client.Beta` in C# and Go, `client.beta()` in Java and Rust, and `$client->beta` in PHP. It automatically attaches the correct endpoint-specific `anthropic-beta` value to each request: `managed-agents-2026-04-01` for `/v1/agents`, `/v1/sessions` and `/v1/environments`, `mcp-tunnels-2026-06-22` for `/v1/tunnels`, and `agent-memory-2026-07-22` for `/v1/memory_stores` on the Claude API.

These beta APIs still require their header on every request. Keep the map only for code paths that continue to make raw HTTP requests, where you add the header yourself.